A nurse on night shifts wants quick answers about her investments: which portfolios she can reach, what she holds, how her cash is split, and what a particular past transaction was. She wants to know whether an assistant has the means to fetch each of these.

The Scalable Capital plugin for Claude lists portfolio and account tools whose names match those questions. They include:

- `get_account_profile`
- `get_portfolio_overview`
- `get_portfolio_holdings`
- `get_portfolio_cash_breakdown`
- `get_wealth_overview`
- `get_transaction_details`
- `list_accessible_portfolios`

Claude can view her account information once she has authorised the connection to her Scalable account. The plugin's listing in the Claude marketplace warns that AI makes mistakes and that Scalable Capital does not review or monitor Claude.